**The iterator returned by `Events.ListAutoPaging`**

Calling `client.Beta.Sessions.Events.ListAutoPaging` in the Anthropic Go SDK yields an auto-paginating iterator over a Claude Managed Agents session's events (beta). Three methods drive it. `Next()` advances the loop, `Current()` returns the event at hand with its `Type` and `ID`, and `Err()` reports any failure once the loop has ended. The arguments are a context, the session ID and `anthropic.BetaSessionEventListParams{}`.

```go
iter := client.Beta.Sessions.Events.ListAutoPaging(ctx, session.ID, anthropic.BetaSessionEventListParams{})
for iter.Next() {
    event := iter.Current()
    fmt.Printf("%s: %s\n", event.Type, event.ID)
}
if err := iter.Err(); err != nil {
    panic(err)
}
```